**Q: We summarize history on request in our Messages API agent. Can we avoid pausing the conversation, and keep the latest turns intact?**

Yes. On-demand compaction, which replaces earlier messages with a summary Claude writes when your application asks, has a variant for each need. Background compaction runs the compaction request while the conversation carries on with its full history, then swaps the summary in when it arrives. Keep-tail compaction summarizes only the older turns and keeps the last few turns word for word after the summary.

For agents built on the tool runner, the Anthropic SDK helper that runs the tool-use loop, there is also a tool runner compaction helper. This method sends the compaction request for you once the current turn and its tool calls finish.